**Q: We're paying 1.1x for `inference_geo: "us"` on the Claude API. Does that buy us a separate rate limit pool?**

No. Rate limits are shared across all geos. The Claude API offers exactly two inference geos, `"us"` (inference only on US-based infrastructure) and `"global"` (inference in any available geography), and requests to either one count against the same limits.

Splitting traffic half and half between the two values therefore gives you no more throughput than sending everything to one. The 1.1x price on Claude 4.6 and later models pays for where inference runs, not for additional headroom. When you size a workload against your rate limits, add the US-only and global requests together.